**Adding an MCP server from a JSON file through a pipe**

An MCP server configuration saved in a file such as `server.json` doesn't need to be pasted inline as a quoted string. Starting with Claude Code v2.1.327, you can pipe the file's contents in, provided you do so from outside a Claude Code session. Where the quoted JSON would normally go, write a single hyphen, `-`, as the last argument to `claude mcp add-json`:

```bash
cat server.json | claude mcp add-json <name> -
```